A banker who needs a buyer list, a merger model, or a strip profile in Cowork can get all three from one add-on plugin, which also drafts teasers, process letters, and confidential information memorandums (CIMs). It belongs to the financial services plugin set, which works in Claude Code too, and it goes in after the financial analysis core plugin whose shared tools and data connectors it uses. The add-on is the investment banking plugin. Have a qualified professional check the resulting analysis before acting on it.